**Which deny rule stopped file changes in older Claude Code releases**

Blocking edits to a file required an `Edit` deny rule in Claude Code versions before v2.1.208. From that version until v2.1.228, denying reads on a path also stopped the Edit tool, while the Write tool remained unblocked by it. Starting with v2.1.228, one `Read` deny rule refuses Edit and Write alike, with the error "File is covered by a Read deny rule".